**MCP SSE transport in Claude Code**

The SSE transport for MCP (Model Context Protocol) servers gained support in Claude Code 0.2.54, released on April 2, 2025. SSE stands for server-sent events. A little over a month later, on May 9, 2025, version 0.2.106 extended the feature so that configs for MCP SSE servers could specify custom headers.